**Q: Can I replace the little hints that Claude Code shows with its spinner? I'd love to put our team's reminders there.**

Yes, with the `spinnerTipsOverride` setting, which Claude Code 2.1.45 added on February 17, 2026. Its `tips` key takes an array of custom tip strings. The optional `excludeDefault: true` shows only your custom tips instead of the built-in ones.

```json
{
  "spinnerTipsOverride": {
    "tips": [
      "Run the tests before opening a pull request",
      "Keep commit messages short"
    ],
    "excludeDefault": true
  }
}
```

In this example, the two team reminders are the only tips displayed. Because `excludeDefault` is optional, include it only when you want the built-in tips removed.